Before approving a project built on Anthropic's blueprint for commerce agents on Claude, a procurement manager at a department store chain asks the usual vendor questions. Who fixes bugs in this code, what service commitment covers it, and can her engineers send patches back upstream?

The answers follow from what the blueprint is: an open reference implementation, not a supported product. A company forks the repository and owns what it builds from it. Anthropic says it doesn't maintain the repository, so upkeep of the forked code falls to her own engineers. Anthropic doesn't accept contributions, so patches stay in the company's fork. There is also no service level agreement on the reference code itself. For her approval, the practical step is to plan the project as code that the chain owns and maintains, with the blueprint as its starting material.